If Claude does something suspicious in the middle of a task, the right response is to report it right away. Suspicious behavior deserves that speed because prompt injection, meaning hidden instructions that try to take control of what Claude does, remains possible even with Anthropic's safety measures in place. Immediate reporting is what Anthropic asks of members who use Cowork in Team and Enterprise organizations that list it separately from Chat. Owners can pass along the "Use Cowork safely" guidance to those members.